**Runtime settings beside the Zoom credentials in a Zoom Phone app**

Beyond OAuth, webhook and Smart Embed values, a Zoom Phone integration commonly has a few runtime settings of its own. The Zoom plugin for Claude, partner-built and stored in anthropics/knowledge-work-plugins, names four in its Zoom Phone reference. Two of them matter only when the app uses NextAuth: `NEXTAUTH_URL` and `NEXTAUTH_SECRET`. The other two, listed with no such condition, are `PORT` and `NODE_ENV`.

```
NEXTAUTH_URL=
NEXTAUTH_SECRET=
PORT=
NODE_ENV=
```